**If I drop the tool runner and call `toolResult` myself in TypeScript, does the toolset then run inside the browser's container?**

It doesn't. The tool runner and `toolResult` (`tool_result` in Python) both run the beta browser toolset of the Claude SDK in the process of the code that calls the API. Choosing one over the other changes who writes the loop, while the toolset stays in that same process.

That process should live outside the browser's container, so the browser and the toolset end up on different filesystems. Handle the browser as remote and follow the rules for remote and hosted browsers. One of them is that `BetaNodeFilePolicy` (`BetaLocalFilePolicy` in Python) checks the SDK process's filesystem and doesn't protect the browser's.